Priya runs IT at a tutoring company where three separate internal tools call Zoom: a scheduler, a recordings archiver and an attendance report. On busy mornings the scheduler gets turned away even though it makes few requests, and she wonders whether the other tools could be to blame.

They could be. The Zoom Plugin, a partner-built Claude plugin in Anthropic's knowledge-work-plugins GitHub repository, includes a REST API rate-limits reference that explains the rules. It says Zoom APIs enforce rate limits to ensure fair usage, that the limits vary by endpoint category and by account type, and that they are shared across all apps on an account. Priya's archiver and report therefore draw on the same allowance as her scheduler. To plan, she should add up the traffic from all three tools and compare it with the limits for her account type and each endpoint category.